# Worked Example: Logging a Call with an Unconverted Lead

Suppose a business owner finishes a call with Dana, a prospect, and asks Claude to log it in Salesforce through the `crm-autopilot` skill of Anthropic's small-business plugin. An open Opportunity (Salesforce's deal record) seems related to the conversation.

The skill has Claude look for Dana's email address on both the `Contact` and `Lead` objects, adding `IsConverted = false` to the Lead search. That condition exists because a lead's row stays in Salesforce after conversion and would otherwise turn up next to the resulting Contact. Here the only match is an unconverted Lead, and it is reported to the owner as a lead.

A call is recorded as a `Task` with these values:

| Field | Value for Dana's call |
|---|---|
| `Subject` | The call's subject |
| `Description` | The summary, never the transcript |
| `ActivityDate` | The real date of the call |
| `Status` | Completed |
| `TaskSubtype` | Call |
| `WhoId` | Dana's Lead `Id` |
| `WhatId` | Empty |

`WhoId` accepts a Contact or Lead `Id`, and `WhatId` accepts an Opportunity or Account `Id`. Either field may be set alone. The one constraint is that a Lead in `WhoId` requires an empty `WhatId`, because Salesforce rejects an activity naming a Lead and an Opportunity together. The skill therefore has Claude say that the deal is unset and that it attaches once the lead is converted.

Had the exchange been an email, the same `Task` fields would apply with `TaskSubtype` = Email. A meeting would instead be an `Event` with `Subject`, `Description`, the real times in `StartDateTime` and `EndDateTime`, `WhoId` and `WhatId`.